The Horizon3 NodeZero plugin for Claude provides seven tools, named in its Claude marketplace listing as follows:

```
fetch_h3_graphql_docs
get_h3_terminology
get_pentest_details
get_vulnerability_details
run_h3_graphql_query
run_h3_graphql_request
setup_pentest_scope
```

Three of the names begin with `get_`, two begin with `run_`, one begins with `fetch_` and one with `setup_`. The plugin itself is for running NodeZero pentests (penetration tests), analyzing exploits and verifying fixes.